A tech lead at a small e-commerce shop sees charges arriving as his team pushes, and wants them to stop while keeping the rules about who signs off.

His repository uses Claude Approvals, the GitHub check that reports who still has to approve. The billed runs come from classifiers, the names such as `claude/code_review` that a policy rule reads. Taking `claude/code_review` and any other classifiers out of the policy files stops the billed runs that the policy starts. In his file, that means removing lines like this:

```yaml
    override:
      - { if: "claude/code_review = pass", verdict: { claude: approves, seats: 1 } }
```

There are side effects. Removal can change who has to approve: here, the override that lowered two people to one is gone. It normally also stops automatic Code Reviews.